**Keeping an automated run off the release branch**

Fatima administers her company's GitHub organization. A developer has added "never push to release" to an automated prompt, and she wants a real control in place of a polite sentence.

For Claude Code cloud scheduled tasks, which are saved prompts that run on Anthropic's infrastructure (research preview, formerly called routines), that control lives on GitHub. Branch protection rules or rulesets determine which branches a run can push to. By default a run pushes to a `claude/` branch unless its prompt names another, and Fatima's rules set the limit on that.

There is a catch to check. GitHub applies the rules to the GitHub access that was connected for the task. If that access can bypass a rule, the rule will not block the push, so she should confirm that the connected access has no bypass.